Memory stores in Claude Managed Agents are workspace-scoped collections of small text documents that persist across sessions, offered in public beta. Self-hosted environments can generally use them as a synced local copy, with two platform exceptions. They are not available on self-hosted environments on Claude Platform on AWS, nor on self-hosted environments on Claude Models on Google Cloud (Anthropic managed).